# The life of a long-running call in Claude's async tools

A tool call on the Claude Messages API ordinarily gets one result. Async tools, available on Claude Opus 4.8 and newer models with no beta header of their own, let a call to a custom tool receive several. The `status` field of each `tool_result` block marks where the call stands. `running` means the work is under way and more results are accepted. `completed` means the call has ended, and `failed` means it has ended with an error.

Between the first `running` result and the final one, a supporting model such as `claude-opus-5-6` stays active. Two consequences follow from that interval.

The first concerns idle time. Claude may run out of useful work and have nothing to report before the outcome arrives. The wait tool, declared in `tools` with type `wait_20261101`, exists for that situation. Claude calls it, and the application answers the call, so the waiting happens on the application's side. In its absence Claude could only check on the work repeatedly or close its turn with nothing to say.

The second concerns order. Suppose a `run_tests` call is still `running` and the agent also has a deploy tool. Claude keeps working, so it can call the deploy tool before the tests have passed, and the same holds for a payment that awaits approval. A prerequisite of this kind has to be enforced in the application's own code, without depending on how Claude reads a tool result. The `status` value doesn't settle the matter either: `completed` states that the test call has ended, while the outcome of the tests is in the result's content.